A gym owner named Rafael likes the idea of describing a follow-up sequence and having it built for him, but one thing worries him. If a half-finished version switched on by itself, his members could start getting messages he never read.

The listing for Workflow Builder for GoHighLevel, a plugin in the Claude marketplace, addresses this directly: "New workflows are saved as drafts and go live only after your separate yes." Creating and launching are therefore two different steps. The design-automation skill checks the new GoHighLevel workflow and saves it as a draft after approval. Turning it on belongs to another skill, publish-automation, which runs a last check and needs its own yes. Rafael's approval to save the draft does not count as permission to go live.